A backend developer named Tomasz has written a paragraph of standing instructions for a recipe assistant, and he isn't sure where it belongs in his Python request to the Claude API. So far he has been gluing the paragraph onto the front of whatever the user types.

The Claude API has a dedicated place for this text. Standing guidance on how Claude should respond is called a system prompt. It needs no special structure: it is defined as a plain string. That string goes into the `client.messages.create` call through the `system` parameter, next to `model`, `messages` and `max_tokens`.

```python
system_prompt = """
You are a helpful cooking instructor.
Explain recipes one step at a time.
"""

client.messages.create(
    model=model,
    messages=messages,
    max_tokens=1000,
    system=system_prompt
)
```

Tomasz's `messages` now holds the conversation, and `system` holds his instructions.